Before Claude answers a gardener's question, a plant-care chatbot fetches thirty candidate articles. The most useful one is usually among them but often sits near the bottom, and the developer's hand-tuned scoring formula hasn't fixed the order.

A reranker handles this step: it takes a query and a list of documents and returns them ranked by relevance to the query. Voyage AI by MongoDB offers rerankers alongside its embedding models, and in the `voyageai` Python package they are called with `rerank()`. The chatbot would pass the gardener's question and the thirty articles, then give Claude the top few.

`rerank-3` has the highest accuracy and is recommended for most applications, which makes it the starting point here. `rerank-3-lite` is optimized for latency and cost. `rerank-2.5` is the previous generation of `rerank-3`, and `rerank-2.5-lite` precedes `rerank-3-lite`. All four have a 32,000-token context length.